**Tabletop exercise: one abusive tenant, two configurations of the Claude API**

Scenario: a writing-assistant service runs three corporate tenants, North, East and South, through one Claude Platform organization. Requests from East lead to a safety enforcement action by Anthropic, which runs automated safety classifiers over API traffic. Walk through both configurations and note who is affected.

**Round 1: no user profiles.** The service labels tenants only with `metadata.user_id`, a free-text value. All three tenants' requests arrive under the same organization, and that label is the most that separates them. East alone can trigger an enforcement action that applies to the entire organization, which North and South also depend on.

**Round 2: a user profile for each tenant.** A user profile lets Anthropic tell one end customer's requests from the others'. The service created one per tenant, once, with `POST /v1/user_profiles`, and received three opaque IDs beginning `uprof_`. An ID carries none of the details submitted at creation. Each request made for a tenant includes that tenant's ID. The restriction or ban can now apply to East's profile instead of the organization. When it does, North's and South's requests are unaffected.

**Discussion prompts**

- *Is the ID sent on some requests or all?* On every request made for that end customer.
- *Is narrow enforcement guaranteed?* The action can apply to the profile; the other tenants are unaffected when it does.
- *Does Round 2 change pricing?* No. On their own, user profiles don't change billing or pricing. A service that uses Linked billing also relies on the profile to identify which customer to bill.